**Decision guide: which API reports Claude usage and cost?**

Three APIs return usage and cost data. The Claude product that your organization uses determines which ones you can call and which key each takes.

| API | Status | Claude Console (Claude Platform) | Claude Enterprise (claude.ai) |
| --- | --- | --- | --- |
| Usage and Cost Analytics API | Beta | Admin API key (`sk-ant-admin01-...`) or another Admin API credential | Analytics API key |
| Usage and Cost API | Legacy | Admin API key or another Admin API credential | Not available |
| Claude Enterprise Analytics API cost and usage endpoints | Legacy | Not available | Analytics API key |

**You run a Claude Console organization.** Both the legacy Usage and Cost API and the Usage and Cost Analytics API are open to you. Build new integrations on the Analytics API, which has more grouping and filtering dimensions.

**You run a Claude Enterprise organization.** The legacy Usage and Cost API is closed to you, so use an Analytics API key with the Usage and Cost Analytics API. For a Claude Enterprise parent organization, that key is the only path to the data, because such organizations do not appear in Claude Console and carry no Admin API keys.

**You use Claude Platform on AWS.** Choose the Usage and Cost Analytics API instead of the Usage and Cost API.

Only the Usage and Cost Analytics API serves both product types. Each of the two legacy options is limited to one of them.